A small bakery's owner has two Discord channels in mind for her bot. One is a scratchpad where she wants every note handled without tagging the bot. The other is a staff room where only two managers should be able to call on it.

The Claude Code Discord plugin in Anthropic's claude-plugins-official repository starts enabled guild channels with `requireMention: true`, so the bot responds only when someone @mentions it or replies to it. Two flags on `/discord:access group add` change the behavior:

```
/discord:access group add 846209781206941736 --no-mention
/discord:access group add 846209781206941736 --allow 184695080709324800,221773638772129792
```

The `--no-mention` flag makes the bot process every message in the channel, which suits the scratchpad. The `--allow id1,id2` flag limits which members can trigger the bot, which suits the staff room. She substitutes her own channel and user IDs.